`HttpResponse`, in the package `com.anthropic.core.http`, is the type that Anthropic Java SDK methods return for binary responses. These methods cover Claude API responses that aren't necessarily parsed as JSON. A file download is one such case: `client.files().download(...)` called with the file ID `file_abc123` yields an `HttpResponse`.

```java
import com.anthropic.core.http.HttpResponse;

HttpResponse response = client.files().download("file_abc123");
```